Writing one million tokens to the cache costs more on Claude Haiku 4.5 than sending them as ordinary input at $1: the charge is $1.25 for the 5-minute cache write or $2 for the 1-hour cache write. Reading those million tokens back costs only $0.10, one tenth of base input. These three figures are the prompt caching rates for this model specifically, and the read share differs on some other Claude models.